After prototyping long-session summarization, the builders of a museum tour-design assistant are told that production will be Claude Mythos 5.1 on Amazon Bedrock. They assume that the design carries over, since Bedrock appears among the supported platforms.

The design relies on on-demand compaction (beta `compact-2026-09-04`) and its append-only form, in which `thinking` blocks in the turns kept after compaction stay valid under preserved thinking. Claude in Amazon Bedrock (`bedrock-mantle`) does have this form, but availability depends on the model as well as the platform. On Amazon Bedrock it is not listed for Claude Fable 5.2, Claude Mythos 5.2 or Claude Mythos 5.1.

The rule is to treat the form as unavailable for any model that the docs do not list on a given platform. For this deployment the team has no append-only form and must measure and decide, and freeze and replay.